Deleting a per-user override with `DELETE /v1/organizations/spend_limits/{spend_limit_id}` removes the spend limit that was set for one Claude Enterprise member through the Spend Limits API. The member then falls back to whatever they inherit from the hierarchy of defaults: their group default, seat-tier default, or organization default. When none of those levels defines a default, the member has no cap and is unlimited.